**The primary stream during a workflow run: what arrives and what doesn't**

The primary stream, `/v1/sessions/{session_id}/events/stream`, carries three kinds of traffic from a Claude Managed Agents (beta) workflow run. Each run thread's lifecycle events arrive there: `session.thread_created` with the `workflow_run_id`, plus the running, idle and terminated status events. The `workflow_run.*` run events arrive too. Tool calls that need your client are cross-posted, just as for any child thread. A run thread's prompt, an `agent.thread_message_received` event, is not included and stays on that thread's own stream.